**Worked example: how evenly does a live feed reach its subscribers?**

A team's MCP server updates the resource `feed://live` on its own schedule, and they want to know whether some subscribers hear about changes much later than others. Timing requests would not answer that. The MCP Inspector's `--load-subscribe <uri>` flag does, because it subscribes sessions to a resource and measures delivery of `notifications/resources/updated`. `--load-subscribers` sets the number of sessions and defaults to `1`, so the team asks for 50.

```bash
mcp-inspector --cli https://example.com/mcp --method tools/call --load \
  --load-subscribe feed://live --load-subscribers 50 --load-duration 30
```

With no tool named, this is a passive run: the Inspector calls nothing and listens for 30 seconds. Each update's delivery latency starts at the first subscriber's receipt, so the figures describe how spread out the deliveries are, not the absolute cost of a fan-out.

Fifty subscribers require an HTTP or SSE server, as any number above one does, and the extra sessions use stored credentials only. Suppose two sessions cannot open or subscribe. They are counted in `failed`, and the run carries on with the other 48. The team cannot add `--load-warmup` to this command, since fan-out excludes it, along with `--load-connections`, `--load-churn`, stepped load and `--load-open-loop`.

The same flags work with `mcpdo tools/call --load` on a connection held by the mcpdo daemon. The team must connect first, because the daemon opens the extra subscribers from that connection's stored settings and credentials, as it does for `--load-connections` and `--load-churn`. The connection's own client serves as the first session. The extras never show in `connections/list` and close at the end. A connection whose `resources/subscribe` stream already watches `feed://live` is listened on and stays subscribed.